**A redirect address rejected during automatic sign-up**

Hamid ships a command-line tool that connects to Model Context Protocol (MCP) servers. On first use it registers itself with each authorization server automatically. One customer's OpenID Connect provider refuses the redirect address, and Hamid notices that his registration request never says what kind of application is asking.

His tool is using OAuth 2.0 Dynamic Client Registration, a mechanism by which a client registers with an authorization server. The 2026-07-28 revision of the MCP specification required clients to specify an appropriate `application_type` during that registration, to avoid OpenID Connect redirect URI conflicts (SEP-837). Hamid adds `application_type` to his registration request with a value suited to his tool.

The same revision deprecated Dynamic Client Registration in favor of Client ID Metadata Documents. It remains available for backwards compatibility with authorization servers that do not support those documents.